**Q: How do I get a summary out of Claude that my script can split into sections?**

Ask for a fixed structure and show a small sample of it. In the Claude Cookbook's summarization guide, the Python sublease summarizer (default model `claude-sonnet-5-5`) requests bullet points nested under an XML header for each section, then demonstrates the shape with a short example inside the prompt:

```
Provide the summary in bullet points nested within the XML header for each section. For example:
<parties involved>
- Sublessor: [Name]
// Add more details as needed
</parties involved>
```

Only one section is demonstrated. In the guide's sample run, the output used the same pattern for all six sections, including `<property details>`, `<term and rent>` and `<special provisions>`, so each one had a tag that code could find.